**So CMEK applies to the Claude API and the Console, right? Just making sure I've understood which products it touches.**

That's correct. Anthropic states that customer-managed encryption keys (CMEK), the Claude Platform feature for encrypting certain stored data with a key your organization owns in AWS KMS or Google Cloud KMS, cover the Claude API and the Claude Console. Those are the two products named in the announcement. The Claude changelog entry also lists the account type for the feature as API. Coverage applies in workspaces where an admin has attached a key, and workspaces without one aren't affected.